Suppose a science teacher finds a bonus question on a student handout that appears nowhere in her plan. She would have no time set aside for it and no idea where it came from, so she asks whether Claude can add such things while laying out pages.

The guide claude-artifact.md in Anthropic's k12-lesson-plan-creation skill (repository anthropics/k12-teacher-skills) gives a firm rule. The file `lesson.json` is the lesson's content, and nothing students read or use belongs on a page unless it is in that file. Decoration is the one exception. If Claude added something while designing, it must put it in `lesson.json` and the plan first. A bonus question could therefore stay on the handout only once it was also written into the file and the plan. The rule is part of the check Claude runs before handing materials over.